**Can I bill my evals to a customer's linked organization?**

*The API accepts it, so is it allowed?*

It isn't. With Linked billing, the Claude Platform OAuth beta that charges Claude API requests to a customer's own Claude organization, you may bill a customer only for usage that they direct. That means the Claude usage which the customer and their users cause in your product. Your own usage, such as testing, evaluations, or work done for other customers, must not be charged to them.

An accepted request proves nothing here, since the Claude API has no way to check this. The responsibility is yours as the app owner, and you accept the Linked Billing Beta Terms (https://www.anthropic.com/legal/linked-billing-terms) when you create the app.